**Is there a way to hook Claude up to Zoho's diagramming tool?**

Yes. Vani by Zoho is a plugin listed in the Claude marketplace at claude.com/marketplace/plugins/vani. Its listing describes three purposes: creating diagrams, visualizing workflows, and managing Spaces in Vani. A Space is the Vani workspace that your diagrams and other content take shape in. The listing page has an "Add to Claude" link for connecting the plugin, and it names the tools the plugin exposes, among them createFlowchart, createMindmap and createSpace, which line up with those diagramming and Space-management purposes.